"Build a minimum viable eval" is a lesson in the Claude Academy course "Introduction to Evals," and its eval (a test on your own cases) includes a judge. On Claude Models on Google Cloud (Google managed), that judge runs only if your organization's policy allows structured outputs. The condition is specific to the Google managed platform; the course's code itself calls the Claude API.